**Q: I'm just getting started. How can my app read someone's calendar preferences in Zoom, and can it change one of them?**

The Zoom Calendar API has three operations under its settings tag for this, and each concerns the authenticated user's calendar settings. `Listsettings` lists all of them. `Getsetting` reads one specified setting, identified by `settingId`, and `Patchsetting` patches one specified setting, so changing a setting is possible.

```
GET   /calendars/users/{userIdentifier}/settings               Listsettings
GET   /calendars/users/{userIdentifier}/settings/{settingId}   Getsetting
PATCH /calendars/users/{userIdentifier}/settings/{settingId}   Patchsetting
```

These paths are listed in the Calendar reference of the partner-built Zoom plugin in anthropics/knowledge-work-plugins, which advises checking each operation's Zoom API Hub page for exact scopes before implementation.